Half the batch-planning chats in a craft brewery's assistant ran on Claude Opus 5.5 and half on Claude Sonnet 5.5. The developer wants a single successor that carries on both sets with their reasoning intact, and has Claude Fable 5.1 pencilled in.

Claude Fable 5.1 covers only half. It and Claude Mythos 5.1 read Claude Opus 5.5's thinking blocks (the reasoning replayed with the history) but not Claude Sonnet 5.5's, which would be dropped as `model_binding_mismatch` while the request returns 200.

Four candidates read blocks from both: Claude Fable 5.2, Claude Mythos 5.2, Claude Opus 5.6 and Claude Sonnet 5.6. Claude Opus 5.5 to Claude Fable 5.2 was observed on the Claude API on 2026-11-25 with `input_transformations` of `[]`. Send the Claude Sonnet 5.5 chats from their original or a linked account.